# What the import from Claude for Government Web carries into Claude Desktop

Claude for Government Web is the web app of Claude for Government. People who worked in it and now use Claude Desktop connected to Claude for Government can bring their earlier work along with an import, which copies conversations, projects, and files from the web app into the desktop app.

The scope follows what you made yourself. Your conversations come over together with the files attached to them. The projects you created come over with their instructions and with the files you added to them. Three kinds of material stay behind:

- files that other people added to your projects
- files that you added to someone else's project
- projects that other people shared with you

Take a project you created in the web app. You uploaded two spreadsheets to it, and a colleague uploaded a slide deck. After the import, Claude Desktop has the project, its instructions, and your two spreadsheets. The colleague's slide deck is not copied.

At the end of a run, the import dialog reports what it brought over, and clicking **Done** closes it out. Imported conversations are then listed in the sidebar, and imported projects are found under **Projects**.

The operation only copies data. A failed import can be tried again. If it fails repeatedly, or if something you expected is missing, ask your administrator. Comparing a missing item with the three exclusions above shows whether it was ever part of what the import copies.